While drawing a data-flow chart for Claude for Outlook, messaging engineer Priya pencilled in an Anthropic server between the add-in and the mailbox, assuming something must relay the credential that reads mail.

She can erase it. The Claude Office add-in gets its Microsoft Graph access token through Nested App Authentication, in which the Office host brokers the token directly into the add-in on the user's machine. The add-in then calls `graph.microsoft.com` itself. The token never reaches `pivot.claude.ai` or any other Anthropic endpoint.

Her chart needs one note on storage. The Microsoft Authentication Library (MSAL) caches the token in the browser's local storage. The exception: while a member is signed in to Claude for Outlook with an organization that manages the add-in from the Enterprise Admin Console, MSAL keeps new copies of the token only in memory.